Hand-rolled retry code wraps every Claude Fable 5.2 (`claude-fable-5-2`) call in an agricultural co-op's crop-disease assistant: on a refusal, it resends the question to another model. The Ruby service uses a provider that lacks server-side refusal fallback support, and the developer wants to delete the wrapper.

`Anthropic::BetaRefusalFallbackMiddleware` in the Anthropic Ruby SDK is meant for such providers, because it has the SDK do the retry. It is installed once, as an argument given when the client is created:

```ruby
middleware: [Anthropic::BetaRefusalFallbackMiddleware.new([{model: provider_model_id}])]
```

Here `provider_model_id` must hold that provider's own ID for the fallback model. Requests then go through `client.beta.messages` with the `fallbacks` parameter left out. Each conversation also gets one `Anthropic::BetaFallbackState.new`, passed on every call as `request_options: {fallback_state: state}`.